A developer for a furniture store has two kinds of customer questions going to Claude: quick ones about opening hours and involved ones about fitting shelving into an awkward room within a budget. He made Claude write out its reasoning for every reply, and the chat now feels slow.

That technique is chain of thought (CoT) prompting. The evaluation answers in the Claude Cookbook guide "Retrieval augmented generation" (July 2, 2024) name two things to weigh. The first is whether the task requires in-depth thinking that a human would need to work through. The second is the cost: CoT increases output length, which may impact latency, meaning the wait for a response. A person wouldn't need to work through opening hours, so he can drop CoT there and keep it for the shelving plans.